A quality engineer writes up one nonconformance at a time but has to report each week on all corrective actions still open. Each write-up session deals with a single defect, so where does the full list come from?

The claude-for-manufacturing plugin solves this with the quality register record. A single run knows only the one nonconformance report (NCR) in front of it, whereas a register of open corrective actions needs every other one too. Each NCR run by `ncr-writeup` and each 8D investigation run by `root-cause-capa` therefore leaves a row behind in the register's own database. The Quality Register page is rebuilt from all of those rows, which gives the engineer the combined view that no individual run could produce.